**`match.ports` in Update Bundle Domain**

`match.ports` gives the port numbers that a Claude Tag Bundle Domain (a Bundle's network rule) covers, in a request to the Claude API's beta Update Bundle Domain endpoint. The value is an array of numbers, sent as the whole list, or null to cover every port. Null is not permitted when the rule is an allow rule.

```json
{"match": {"ports": [443]}}
```